Meeting Facilitation is a heading in the stakeholder-update skill of Anthropic's product-management plugin, and it covers four kinds of meeting. These are the stand-up or daily sync, sprint or iteration planning, the retrospective, and the stakeholder review or demo. For each one the skill states the meeting's purpose, lays out a format to follow, and lists facilitation tips for the person running it.